# FAQ: the two "skip prompt" keys in Claude Code settings

**Why is `skipDangerousModePermissionPrompt` in my `~/.claude/settings.json` when I never typed it?**
Claude Code wrote it. Before a session enters `bypassPermissions` mode, which runs everything without asking, a confirmation dialog appears. Accept it once and Claude Code stores `true` under this key in your user settings.

```json
{
  "skipDangerousModePermissionPrompt": true
}
```

**Does it matter how I enter the mode?**
No. The dialog is skipped for `--dangerously-skip-permissions` and for `defaultMode: "bypassPermissions"` alike.

**Can a repository I cloned remove that dialog?**
An untrusted repository can't skip it for you. The key is read from user, local and managed settings, plus files passed with `--settings`.

**I set it in `.claude/settings.local.json`. Does it count for background sessions?**
It doesn't, because background sessions count only user and managed settings.

**Will `false` force the dialog back?**
Only if no other of those files sets `true`. A value of `false` equals leaving the key unset, and unset is the default, under which the dialog appears.

**Is `skipAutoPermissionPrompt` the same thing?**
It is a separate Boolean that concerns auto mode. On v2.1.352 or earlier, setting it to `true` skips the one-time terminal notice that follows when you or your organization turns on auto mode. It belongs in user or managed settings, and a repository can't set it for you.

**Should I delete `skipAutoPermissionPrompt` after upgrading?**
There is no need. From v2.1.353 on it does nothing, yet Claude Code still accepts the key, so it can remain in your settings file.